Creating an organization's telemetry destination and modifying one later are both POST requests. Creation goes to /v1/organizations/telemetry_destinations with no ID, while a change goes to /v1/organizations/telemetry_destinations/{destination_id}, and each call hands back a pointer to `anthropic.BetaTelemetryDestination`. In the Anthropic Go SDK, these beta operations are `New` and `Update` on `client.Beta.Organization.TelemetryDestinations`:

```go
client.Beta.Organization.TelemetryDestinations.New(ctx context.Context, params anthropic.BetaOrganizationTelemetryDestinationNewParams) (*anthropic.BetaTelemetryDestination, error)
client.Beta.Organization.TelemetryDestinations.Update(ctx context.Context, destinationID string, params anthropic.BetaOrganizationTelemetryDestinationUpdateParams) (*anthropic.BetaTelemetryDestination, error)
```